Suppose a developer searching for a cheaper Claude configuration raises effort by one step and the eval score improves a little. Before attributing the gain to effort, the developer compares realized thinking tokens between the two runs. An unchanged count means that still higher settings on this model family would repeat the same cell for more money, so probing that model's row stops there. The effort dial is then said to be dead for the family.